Context editing and compaction are the two recommended ways to shorten a conversation history on Claude Fable 5.2 without triggering the error caused by invalidated thinking blocks. Compaction qualifies when it keeps no earlier turns after the summary. Outside these two mechanisms, the history should be append-only, meaning new messages are added and old ones are left untouched. An append-only history keeps the cache hit rate high and loses no thinking.